**Configuration edited, rollout still pending**

Writing a new route into chart values or a Docker Compose config file does not finish the job on a Claude Enterprise MCP tunnel. The change still has to be applied to the tunnel stack that is running. If that stack runs on three hosts or clusters, all three need the route added and applied. Deployments managed by Argo CD have one more requirement for the duration of these steps, which is switching off automated sync.